**Q: So my Zoom Meeting SDK app builds fine on Windows, but when I launch it I'm told sdk.dll wasn't found. Did I forget to link something?**

Linking isn't the issue here. The Meeting SDK Windows reference in the Zoom plugin of Anthropic's knowledge-work-plugins repository attributes "sdk.dll not found" at run time to the SDK's DLLs not being copied to the output directory. The fix is a Post-Build Event in the Visual Studio project, entered under Build Events → Post-Build Event → Command Line:

```cmd
xcopy /Y /D "$(SolutionDir)SDK\$(PlatformTarget)\bin\*.*" "$(OutDir)"
```

This command copies the files in the SDK's `bin` folder for the current platform target into `$(OutDir)`, the project's output directory.